Grading model outputs consistently on a 5-point scale is the job Anthropic had in mind for an addition it announced on October 14, 2024. The addition extends the prompt evaluator, the Anthropic Console tool for testing prompts across various scenarios, and using it is optional. It appears in the Evaluations tab as the "ideal output" column.